# A welcome letter to an engineer inheriting a sign-in with Claude integration

Welcome to the project. Here is the background I wish I'd had in my first week with signing in with Claude.

Start with its status. Anthropic offers it as a Beta Service, meaning prerelease software. Our use falls under our agreement with Anthropic (the Commercial Terms of Service are one such agreement) and under the Service Specific Terms. Endpoints, parameters, and behavior are all subject to change while the beta lasts, and the feature might not be suitable for production use.

Next, know which rules apply. Much of the machinery is common to sign-in and Linked billing: endpoints, client authentication, token requests, lifetimes, redirect URI rules, and the definitions of terms. Sign-in then adds rules of its own. If you find that a general OAuth rule and a sign-in rule disagree, a sign-in request follows the sign-in rule.

Scopes, the values that say what an app asks for, are one place where the two features part ways. Sign-in has four, listed under `scopes_supported` in the discovery document: `openid`, `email`, `profile`, and `offline_access`. Either client type may ask for any of them. Linked billing has a different set, the billing scopes.

Finally, expect two hostnames in your logs:

- `identity.anthropic.com` serves the discovery document and the key set, and the issuer is `https://identity.anthropic.com/users`.
- `auth.claude.com` serves `/oauth/authorize`, `/v1/oauth/par` for pushed authorization requests, and `/v1/oauth/token`.

The discovery document isn't guaranteed to name every endpoint. For a missing one, fall back to the endpoint URLs that the general OAuth rules define.